Praise written by a reviewer is not supposed to be turned into a seller's claim in a product description. A review line can serve as evidence about the item, but it keeps its status as a review line. That boundary applies when Claude, working as the back-office merchant agent, drafts listing content, and it is written into the catalog-listings skill in Anthropic's GitHub repository anthropics/commerce-agents.